`POST /api/v2/rum/events/search` searches RUM (real user monitoring) events in the Datadog REST API, covering sessions, views, actions, errors and resources. Its body holds a `filter` object with `query`, `from` and `to`, plus `sort` and `page`. The endpoint reference in the `datadog-api` skill of Anthropic's claude-tag-plugins repository gives the body outline and a sample query:

```
POST /api/v2/rum/events/search
{"filter":{"query","from","to"},"sort","page"}

@type:error @application.id:<id> @error.source:source
```